**Check the policy before attaching a restricted key**

Ahead of attaching an AWS KMS key to a Claude workspace for customer-managed encryption (CMEK), look at whether the key policy is limited to named workspaces. When it is, an unlisted workspace can't use the key, and its compartment ID needs adding before attachment. The list to check sits in the `AllowAnthropicCMEKCrypto` statement, under `StringEqualsIfExists`:

```json
"kms:EncryptionContext:anthropic:compartment_uuid": ["<COMPARTMENT_UUID>"]
```

The condition key carrying those IDs is `kms:EncryptionContext:anthropic:compartment_uuid`.